**Is 128K really the most Claude Haiku 5.5 can ever write in one response?**

*I assumed 128K output tokens was a hard cap everywhere. Some of my offline jobs need longer results.*

The 128K figure is the limit for the synchronous Messages API. On the Message Batches API, Claude Haiku 5.5 can produce as many as 300K output tokens when you send the beta header `output-300k-2026-03-24`. This is a beta capability, and it needs both conditions: a batch request and the header.

If you run other models in batches, the same header raises the limit to 300K for Claude Opus 5.5, Claude Opus 5, Claude Sonnet 5.5, Claude Sonnet 5, Claude Opus 4.8, Claude Opus 4.7, Claude Opus 4.6, and Claude Sonnet 4.6.